The `redact` method on `client.beta.memory_stores.memory_versions` scrubs one historical snapshot in a Claude Managed Agents memory store (public beta). Its intended uses are leaked secrets, PII, and user-deletion requests. Credentials, API keys, and tokens should never be stored in memories, since they are returned verbatim into later sessions that mount the store. If one was written anyway, delete the memory and redact the affected versions. In Python:

```python
client.beta.memory_stores.memory_versions.redact(version_id, memory_store_id=store.id)
```